**We want to propose a brand-new governance policy for MCP. What does it have to go through, and is it the same for changing the contributor ladder?**

A new governance policy for the Model Context Protocol (MCP) passes three steps: consensus in the Governance Working Group to sponsor it, a Process SEP (a SEP that changes a governance process), and a Core Maintainer vote. Substantive revisions to governance docs, meaning changes to a rule's meaning, scope or applicability, use the same three steps. The exception is the Governance document itself, which has its own amendment route. Structural changes to the contributor ladder, the tiers that contributors advance through, follow those three steps and add one more requirement: a community comment period.